Turning a non-streaming cURL call into a streaming one on Claude Models on Google Cloud (Google managed) involves changing the tail of the URL. Requests to this offering are addressed to an Agent Platform endpoint, and an ordinary request's URL closes with `:rawPredict`. Once the request streams, the closing part becomes `:streamRawPredict`.